**Continuous evals in CI: prerequisites and infrastructure**

Continuous evals for Claude Code, meaning a suite of graded tasks that runs in continuous integration (CI) when the agent's configuration changes, have two prerequisites and two infrastructure needs. The prerequisites are a CLAUDE.md and a feedback loop, which belongs to Stage 4: Test in Claude Academy's AI-native SDLC playbook. The infrastructure is a CI system that can run Claude Code non-interactively, and an API key that has budget for the eval runs.